**My code looks for `actor.email_address` in the Compliance API Activity Feed, but SSO starts and directory changes don't have it. What do they carry?**

Those events use other actor types. An action that happens before sign-in finishes, such as `sso_login_initiated`, has `unauthenticated_user_actor`, whose fields are `unauthenticated_email_address`, `ip_address` and `user_agent`. A change that an identity provider such as Okta, Microsoft Entra ID or JumpCloud pushes through SCIM directory sync has `scim_directory_sync_actor`. Its fields are `workos_event_id`, `directory_id` and `idp_connection_type`. That last one holds values like `OktaSCIMV2` or `AzureSCIMV2` and can be `null`. Read `actor.type` first, then choose the field names that belong to it.